Claude Tag is a Claude Code integration that runs `@Claude` as your organization's shared identity. The access that this identity has is configured by an admin. Claude Tag is available on Team and Enterprise plans, and it is intended for giving a team shared access to Claude.